**Q: I keep seeing "remote MCP servers" mentioned alongside the Claude API. What are they, and who runs them?**

They are servers that various companies have deployed and that speak the MCP protocol. As a developer, you connect Claude to them through the Anthropic MCP connector API. The arrangement has two parts. The company operates the remote server that exposes its service or tools, and the MCP connector on the Claude API side is what you use to link Claude to that server. So if a company whose product you rely on has deployed a remote MCP server, your job is to connect to that existing deployment through the MCP connector.